"How healthcare organizations use Claude Tag," Anthropic's article of September 14, 2026, closes with advice for getting started with Claude Tag, the beta product that brings Claude into Slack. It tells healthcare organizations to review the Claude Tag best practices for healthcare organizations and then start with one channel. The suggested steps are to turn Claude Tag on for an alert or support-engineering channel, connect GitHub, and let the team work with it for two weeks before widening the allowlist of approved channels.